# An Afternoon with a Long-Running Agent: A Timeline

This log follows one job on Claude Managed Agents, driven with cURL. `HEADERS` is a shell array holding `Content-Type: application/json`, `x-api-key`, `anthropic-version: 2026-10-21` and `anthropic-beta: managed-agents-2026-04-01`.

**13:00. Agent created.** Priya posts a body to `/v1/agents` with `name`, `model` set to `claude-opus-5-6`, `mcp_servers` and `tools` at the top level. Her `mcp_servers` entry has the name `inventory`, and her `tools` array combines built-in and MCP tools:

```json
"tools": [
  {
    "type": "agent_toolset_20260401",
    "default_config": { "permission_policy": { "type": "auto" } },
    "configs": [
      { "name": "web_fetch", "enabled": false },
      { "name": "web_search", "enabled": false }
    ]
  },
  { "type": "mcp_toolset", "mcp_server_name": "inventory" }
]
```

The `mcp_toolset` line holds no URL. It reaches the server through `mcp_server_name`, which matches the declared `name`.

**13:10. Session started.** She asks for stock summaries saved in `/mnt/session/outputs/`.

**14:30. A call pauses.** The `auto` policy lets a tool call wait for approval. Priya is at her desk and reviews it herself. Had the run been unattended, the answer would have been `deny`.

**15:45. Plans change.** The remaining summaries are no longer wanted, so she interrupts the running session with an event that has a type and nothing more:

```bash
curl -X POST https://api.anthropic.com/v1/sessions/$SESSION_ID/events \
  "${HEADERS[@]}" \
  -d '{"events": [{"type": "user.interrupt"}]}'
```

**15:50. Outputs listed.** Files the agent wrote to `/mnt/session/outputs/` can be listed and downloaded through `/v1/files`. She begins with the listing, scoped to her session:

```bash
curl "https://api.anthropic.com/v1/files?scope_id=$SESSION_ID" \
  -H "x-api-key: $ANTHROPIC_API_KEY" \
  -H "anthropic-version: 2026-10-21" \
  -H "anthropic-beta: managed-agents-2026-04-01"
```